**Google-managed data controls and compliance review in Ruby**

Working from Ruby with compliance review cases, notices and items became supported on 2026-11-24. Google-managed data controls arrived at the same time in two places, Google Cloud projects and user profiles. Anyone checking which release first included these features should look for version 2.14.0 of the Anthropic Ruby SDK (anthropic-sdk-ruby).